Cram mode in the `study-plan` skill, part of the Law Student plugin in Anthropic's claude-for-legal repository, prioritizes high-yield topics on the basis of multi-year bar exam release patterns, meaning how often subjects have appeared on the MBE and MEE. The skill tells Claude not to present those patterns as a forecast. Any claim of the form "this is definitely on the exam" is to be flagged with this tag:

```
[UNCERTAIN — past frequency is not a prediction]
```